**Choosing a valid identifier for a plugin marketplace**

A value like `acme-internal` works for a Claude Desktop on 3P plugin marketplace, while `-acme` fails because it doesn't begin with a letter or digit and `acme.` fails because it ends with a period. Anything longer than 128 characters is out, as is any character other than ASCII letters, digits, periods, underscores, and hyphens. `org`, `org-provisioned`, and `unknown` are reserved. These rules govern the marketplace's `name` in `marketplace.json`.